**Q: I've been holding user input in a queue until my Managed Agents session goes idle. I assumed sending earlier gets refused. True?**

That queue isn't required in a Claude Managed Agents session with async tools (beta, header `managed-agents-2026-04-01`). Your client can send a `user.message` event while tool calls are open, and it doesn't have to wait for the session to become idle first.

The API also accepts a `user.message` at `requires_action`, so a call that is waiting on you doesn't by itself block the message. Keep your error handling, though, because the API still rejects a message in a few cases. Acceptance is the normal result while calls are open, but it isn't guaranteed for every message.